A secondary school chemistry teacher hears from a colleague that Claude can now sum up the time a person has spent with it. He opens the app, sees nothing of the kind in his chats, and wonders where to look and how often a new summary turns up.

The feature is called Reflect, and it sits in Claude's settings under the wellbeing heading. The path is Settings > Wellbeing > Reflect. He opens Settings, chooses Wellbeing, and then selects Reflect.

Reflect gives a recap of the user's time with Claude once a month, so that is the rhythm he should expect. The Claude changelog announced it on July 9, 2026 as a beta, available on the web and in Claude Desktop with memory turned on.